**Q: My Anthropic telemetry destination reports `invalid address`. That has to mean I misspelled the hostname, doesn't it?**

Not necessarily. On `anthropic_telemetry_destination` in the Anthropic Terraform provider, `delivery_health.traces.last_error` reads `invalid address` in two cases: a hostname that doesn't exist, and an address that isn't publicly routable. Check both.

The field describes the most recent failed delivery. Other example messages are `temporary DNS failure`, `TLS failure`, `timeout`, `connection failure`, `HTTP error (status 503)` and `redirect (status 301)`. The message never contains the endpoint's response body, a header value, a network address or TLS details. Anthropic's OpenTelemetry export guide explains the likely cause of each error.